**An accepted message wakes a blocked thread**

Two calls await your answers, and you send a message instead. Once accepted, it can set the thread going while both calls remain unanswered. A message from inside the session can do likewise, as can a single answer or an update that takes away the tool of a waiting call. The activity may be short, ending in idle before the agent says anything. These are the early triggers of the `requires_action` to `running` change under Claude Managed Agents async tools (beta); the last answer is the ordinary one.